**`invalid_tag_value` error**

`invalid_tag_value` is the HTTP 400 error that the Claude API's beta Organization API returns when a tag value breaks its rules. A valid tag value is a string of 1 to 256 characters that has no leading or trailing whitespace, no `anthropic:` prefix in any letter case, and no control, line-break, invisible or blank-looking characters. A project's tags also accept `null`, which removes a key's value.

```
details: BetaInvalidTagValueErrorDetails
  error_code: "invalid_tag_value"
```